DMCA §512(c)(3)(A)(v) is the good-faith-belief element of a takedown notice. It requires the notice to include "a statement that the complaining party has a good faith belief that use of the material in the manner complained of is not authorized by the copyright owner, its agent, or the law." The takedown skill in the ip-legal plugin of Anthropic's claude-for-legal repository quotes this provision at Step 4 of its send mode, where the sender forms that belief on the record.